**Case Notes: Amplitude, Rogo and Clay on Claude Managed Agents**

When Anthropic introduced self-hosted sandboxes for Claude Managed Agents in public beta on May 19, 2026, it named three customers, each paired with a sandbox provider. A self-hosted sandbox moves tool execution into the customer's configured environment. The agent loop, which is responsible for orchestration, context management and error recovery, remains on Anthropic's infrastructure.

**Amplitude with Cloudflare.** Amplitude was building Design Agent, an internal tool for on-brand production UI and marketing design, and was using Managed Agents with Cloudflare for tighter observability and control. Cloudflare uses microVMs and lighter-weight isolates to run sandboxes at scale. It leaves outbound requests in the customer's hands by three means: customizable proxies that can audit, reroute or modify egress (outbound traffic), zero-trust secrets injection, and the ability to reach internal services over Cloudflare's network.

**Rogo with Vercel.** Rogo, an AI platform for institutional finance, was building an analyst agent on Managed Agents and Vercel Sandbox to handle its proprietary data securely. In the Vercel pairing, the model, tools and session state are handled by Managed Agents. Credentials never enter the sandbox, because the Vercel Sandbox firewall injects them at the network boundary. Vercel's sandboxes also offer VM security, VPC peering, bring your own cloud and millisecond startup time.

**Clay with Daytona.** Sculptor, Clay's GTM engineering agent, was described as building, testing and monitoring workflows autonomously on Managed Agents and Daytona.

Anthropic described the Amplitude and Rogo agents as being built at the time of the announcement.